A regional gym chain is launching a January membership offer, and Tomás, its marketing coordinator, has to build the ads for Facebook and Instagram. His worry is money. He doesn't want an assistant raising a budget or changing a bid while he isn't looking.

Facebook Ads by Markifact, a plugin in the Claude marketplace, addresses both the work and the worry. According to its listing, Markifact's Facebook Ads MCP, the part of the plugin that does the advertising work, builds Facebook and Instagram campaigns, ad sets and ads. The listing says it also manages budgets, bids, audiences and creatives. On the question of control, the listing states: "Every change waits for your approval." By that description, a new ad set or a budget adjustment for the gym's offer would wait until Tomás approves it.